The model provider's Auto mode review, the default on a Claude Desktop LLM gateway deployment, travels with ordinary traffic. A session asks for the review inside its normal request, and the provider sends its verdicts, meaning its decisions on each action, back with the response. For an action that gets a verdict, the session makes no separate request. So that the provider can judge actions, the request describes the session, including details such as folder paths and a user name.